**How to vary style and model in a Python legal summarizer built on Claude**

Attorneys and tenants may want different summaries of the same sublease. This function, written with the Anthropic Python SDK, gives you two places to adjust. Its prompt is shortened here.

```python
import anthropic

client = anthropic.Anthropic()


def summarize_document(
    text, details_to_extract, model="claude-opus-5-6", max_tokens=16000
):
    details_to_extract_str = "\n".join(details_to_extract)
    prompt = f"""Summarize the following sublease agreement. Focus on these key aspects:

    {details_to_extract_str}

    Sublease agreement text:
    {text}
    """

    response = client.messages.create(
        model=model,
        max_tokens=max_tokens,
        system="You are a legal analyst specializing in real estate law, known for highly accurate and detailed summaries of sublease agreements.",
        messages=[
            {"role": "user", "content": prompt},
        ],
    )

    return next(block.text for block in response.content if block.type == "text")
```

The `system` prompt casts Claude as a real estate legal analyst, a single user message carries both instructions and document, and the last line returns the first text block in the response.

**To change the style, edit the prompt.** With Claude Opus 5.6 as the default here, wording in the prompt guides how the summary reads. Three dimensions are open to adjustment: how verbose the summary is, how much technical terminology it contains, and whether it stays high-level or goes into lower-level detail. For a tenant, you might add a sentence asking for a brief overview with little technical vocabulary. For an attorney, you might request a fuller treatment that keeps the legal terms.

**To change the cost, edit the model.** Leave the default of `claude-opus-5-6` in place at first, since legal summaries must be accurate and Claude Opus 5.6 is the recommended starting model. If document size or volume makes cost a concern, try a smaller model such as Claude Haiku 5.5 by passing `model="claude-haiku-5-5"`.